**Who is allowed to mark a step as approved**

Only the approver, or the checking system itself, should write the fact that an approval or check passed. A statement from Claude doesn't qualify, nor does a ticket comment or email relayed by a tool. With async tools on Claude Platform, where Claude keeps working while a call runs and may request a deploy or payment early, the application consults these records of its own on each risky call and refuses the call until they show a pass.